**Beta type definitions keep the async tools fields (Python, TypeScript)**

The beta types of the Claude Python and TypeScript SDKs include the wait tool and the `status` field of a `tool_result`, the two parts of async tools on the Messages API. A working loop therefore keeps its structure when a beta feature such as server-side `fallbacks` is added. Edits are confined to the `create` call, which becomes `client.beta.messages.create` and sends that feature's beta header, and to the type names, such as `ToolResultBlockParam` becoming `BetaToolResultBlockParam` in Python.